A build engineer at a robotics startup packages a custom secure shell program for the team and points Claude Desktop at it. His package contains only the main program, and he wonders where the app will find the companion tools for keys.

When `sshClientPath` (Claude Desktop 1.46388.1 or later) pins an `ssh` program for SSH remote sessions, Claude Desktop looks in the pinned program's directory for two other OpenSSH tools, `ssh-keygen` and `ssh-add`, and takes them from there when they exist. Otherwise each tool has its own fallback:

* `ssh-keygen` comes from the user's `PATH`.
* `ssh-add` comes from the operating system's own OpenSSH, or else from the `PATH`.

With his current package, the app would mix his `ssh` with tools from other installations. Placing `ssh-keygen` and `ssh-add` in the same directory as the pinned `ssh` makes all three come from his build.